Mei runs engineering for a small logistics company and is experimenting with the `anthropics/agent-sdk-workshop` repository. She wants two things that the repo does not yet have: a function her agent can call to look up shipping rates, and a helper agent dedicated to summarizing delays. Her first instinct was to paste both into a scratch file beside her experiment.

The repository has a shared library, and it can be extended with both kinds of component. Each has its own recipe in the `extend/` directory:

- To add a new tool to the shared library, follow `extend/add-a-tool.md`.
- To add a new sub-agent to the shared library, follow `extend/add-a-subagent.md`.

The rate lookup is a tool, so Mei starts with the first recipe. The delay summarizer is a sub-agent, so it belongs with the second. Both recipes reuse patterns from the workshop's guided demo and breakouts.